**Q: Are automatic resumes "free" against `max_iterations` in the Claude tool runner? None of my own functions run during them.**

**A:** They are counted. In the Python tool runner from `anthropic` 1.1.0 and the TypeScript one from `@anthropic-ai/sdk` 0.121.0, each automatic resume of a `pause_turn` response uses up one iteration of `max_iterations`.

A `pause_turn` happens when the Claude API's server-side loop for tools like code execution or web search reaches its iteration limit. If a task pauses three times, the runner (a beta feature) spends three iterations on resuming, so leave room for them when you choose the value. Releases older than those versions don't resume at all: they return the paused turn as the final message with no error.